Keiko manages a mixed fleet at an architecture firm: new laptops, older ones that can't run a virtual machine, and Windows PCs set up with an older installer. She needs to know what kind of session staff create when they simply type on the opening screen.

In Claude Desktop on third-party (3P) with Unified Claude on, a conversation started from the home screen is a task on every device that can run tasks. From Claude Desktop 20.3155.0, that includes devices that can't run Claude's virtual machine. From Claude Desktop 20.10192.0, it also includes Windows devices with the legacy `.exe` install.

The classification decides which retention key applies: `taskSessionRetentionDays` covers such a conversation, while `chatSessionRetentionDays` covers Chat conversations. Keiko should check each group's app version, since on 20.10192.0 or later both of her older groups create tasks from the home screen.